When `flask` is the single completion option, a Model Context Protocol (MCP) server on version 2026-07-28 can report it with `values: ["flask"]`, `total: 1` and `hasMore: false`, the last meaning that no further options exist beyond those sent. These three go in `completion`, next to `resultType: "complete"`, inside `result`. With `jsonrpc` and `id` added, the message is a `CompleteResultResponse` to `completion/complete`.

```json
{"jsonrpc": "2.0", "id": "completion-example", "result": {"resultType": "complete", "completion": {"values": ["flask"], "total": 1, "hasMore": false}}}
```